Lucía reviews other people's migrations and is sceptical of status badges. She asks whether the display decides for itself that a module passed, and what would happen if the results file said something loose like "mostly fine".

In the code-modernization plugin for Claude Code, the early-access live progress pane makes no such judgement. It only displays verification verdicts; a script computes them, and the pane reads them from `analysis/<system>/VERIFICATION.json` once `/code-modernization:modernize-verify` has run. Three verdicts count: `PROVEN`, `PARTLY PROVEN` and `NOT PROVEN`. Any verdict that is not exactly one of those three is ignored, so the wording "mostly fine" would never be shown to Lucía as a module's verdict.